A hotel booking startup moved to an internal mail relay that accepts messages without a login. The developer deleted the old password but left `username: mailer` in place, and now the server for the guest-messaging agents sends no email.

In self-hosted Claude Managed Agents, `mail.username` (environment variable `CMA_MAIL__USERNAME`, no default) is the name the server uses to sign in to the SMTP server. It works as a pair with `mail.password`: set both or set neither. When just one is present, the server can't send email.

This relay needs no sign-in, so she removes `username` from the settings file and sets no password:

```yaml
mail:
  host: smtp.example.com
  from: cma-server@example.com
  recipients:
    - alerts@example.com
```

For a relay that does require a login, she would keep `username` in the file and supply `CMA_MAIL__PASSWORD` in the server's environment. Either change is followed by a restart.